Agents on a self-hosted Claude Managed Agents server with the `bedrock` provider can use a Claude model that is newer than the server itself. This works because the server reads the lists of Claude models from Amazon Bedrock, a behavior that is on by default and controlled by `inference.list_models` (`CMA_INFERENCE__LIST_MODELS`). The server also puts text in front of every model ID for Bedrock: `us.anthropic.` normally, or `anthropic.` when `inference.api` is `messages`. To use different text, set `inference.model_id_prefix` (`CMA_INFERENCE__MODEL_ID_PREFIX`).